Not every AWS route to Claude Opus 5.5 uses a prefixed model name. Amazon Bedrock does, but Claude Platform on AWS takes the same plain string as the Claude API. Microsoft Foundry takes it as well, and so do both variants of Claude Models on Google Cloud, the Google managed one and the Anthropic managed one. On all five of those platforms, the model ID to configure is `claude-opus-5-5`.